`config.type: "self_hosted"` is the environment setting in Claude Managed Agents that divides an agent's work between two places. The agent loop continues to run on Anthropic's orchestration layer, while tool execution moves to infrastructure you control. Bash commands, file operations and code all run inside your own container, so filesystem contents and the sandbox's network egress never leave your environment. The alternative value is `config.type: "cloud"`, under which Anthropic runs the container for you.